The Claude API skill's `cost-optimize` and `hillclimb` commands for Claude Code were measured by Anthropic on tau2-bench retail, using earlier models. Cache breakpoints from `cost-optimize` cut cost per task, and the pass rate dropped by less than the spread of identical runs. One `hillclimb` search found savings by lowering effort and moving down a model tier. Its prompt edits brought no durable gain, and it finished below the stricter floor it used for its own verdicts. A second search began from the lower-cost model at default effort and kept nothing.